`anthropic` is the name of the gem that contains the Anthropic Ruby SDK for the Claude API. Install it from a shell:

```bash
gem install anthropic
```

Once the gem is installed, a Ruby program loads it with a `require` statement that uses the same name. After that line, the `Anthropic::Client` class can be instantiated to make requests:

```ruby
require "anthropic"

client = Anthropic::Client.new
```